The settings screen of a comic-script editor has a model picker, and its developer wants a "finish elsewhere if refused" switch to appear only for models that support it.

The switch corresponds to Resumable Messages on Claude Platform, a beta enabled with the header `resumption-2026-10-08`, under which another model might take over a refused turn. Fourteen models support it:

| Family | Model IDs |
| --- | --- |
| Haiku | `claude-haiku-5-5` |
| Sonnet | `claude-sonnet-5-6`, `claude-sonnet-5-5`, `claude-sonnet-5` |
| Opus | `claude-opus-5-6`, `claude-opus-5-5`, `claude-opus-5`, `claude-opus-4-8` |
| Mythos | `claude-mythos-5-2`, `claude-mythos-5-1`, `claude-mythos-5` |
| Fable | `claude-fable-5-2`, `claude-fable-5-1`, `claude-fable-5` |

Support doesn't guarantee a handoff for a given refusal, which depends on `stop_details.resumption.type`. The retry's `model` must also be one that a fallback credit retry allows.